**Three things a provider change must not make worse**

Existing configurations, the state that Terraform recorded under the old provider, and the effects of an apply are the three points of compatibility that a provider must keep. To test a pull request against them, a reviewer compares two builds, one from the head (the proposed change) and one from the base branch, which counts as released. If any of the three works worse on the head build, the change is breaking. This is the rule that the Anthropic Terraform provider sets out in its REVIEW.md.